`com.anthropic.models.beta.messages.*` is the import that brings in the beta types used for class-based tool calling in the Anthropic Java SDK, including `MessageCreateParams` and `BetaMessage`. `Model` lives elsewhere, in `com.anthropic.models.messages.Model`. The request goes through `client.beta().messages().create(...)`. In this example `GetWeather` is a Java class that defines a weather tool:

```java
import com.anthropic.client.AnthropicClient;
import com.anthropic.client.okhttp.AnthropicOkHttpClient;
import com.anthropic.models.beta.messages.*;
import com.anthropic.models.messages.Model;

AnthropicClient client = AnthropicOkHttpClient.fromEnv();

MessageCreateParams.Builder createParamsBuilder = MessageCreateParams.builder()
    .model(Model.CLAUDE_OPUS_5_6)
    .maxTokens(2048)
    .addTool(GetWeather.class)
    .addUserMessage("What's the temperature in New York?");

BetaMessage response = client.beta().messages().create(createParamsBuilder.build());
```